An accountant adds up every employee's Claude-in-Slack costs for the quarter and comes out short of the total. She rechecks her formulas twice.

The gap can be legitimate. When the Analytics API's beta cost endpoint (Claude Enterprise plans) groups Claude Tag spend by `claude_tag_user_id`, a row with a null ID gathers spend that can't be tied to a person. Examples include:

- the channel session's own work, which is `monitoring` spend
- work that Claude began on its own in a thread started by Claude, another app or a bot, which is `proactive` spend
- a scheduled routine whose creator can't be identified

Because of this, the per-user rows can sum to less than the Claude Tag total. The accountant should look for the null row in her export and report it as unattributed spend rather than dropping it.